**Q: Am I right that the incident agent in Anthropic's SRE webinar uses the tools that come with Claude Managed Agents and also some custom ones?**

That's correct. The agent in "Cooking with Claude: Building an SRE Incident Response Agent" combines two kinds of tools. One is the built-in toolset of Claude Managed Agents. The other is a set of custom tools, which the developer's own application handles. Mixing the two is one of the webinar's stated learning goals. In this build, the custom tools are what let the agent open a pull request and hold that action behind a human's final decision.